Judging an AI's attempt to recreate an analysis you did earlier involves more than its final numbers. Look at the output it delivered, at the approach it took to the task, and at the way it conveyed what it found. Product, approach and communication are the three things to question when systematically evaluating results in the delegation diligence loop, which Claude Academy teaches in Claude 101 as a way to decide what analytical work to hand to AI.